The Clear Street Studio connector for Claude names each of its tools with the prefix `studio-public-api.`. Eight of the tools concern accounts and entities, in four matching pairs whose names refer to the account or entity itself, its profit and loss (P&L) summary, its activity and its real-time activity:

```
studio-public-api.get_account
studio-public-api.get_entity
studio-public-api.get_account_pnl_summary
studio-public-api.get_entity_pnl_summary
studio-public-api.fetch_account_activity
studio-public-api.fetch_entity_activity
studio-public-api.fetch_account_real_time_activity
studio-public-api.fetch_entity_real_time_activity
```